**Freezing the handwriting reader, cloning the historian**

A family-history app has a historian agent that passes old letters to a transcriber agent. The developer trusts version 3 of the transcriber and wants it fixed there while experiments continue. Large family trees should also be shared out among duplicates of the historian.

Both wishes fit in the `multiagent` argument of `anthropic_beta_agent` in the Anthropic Terraform provider. In the subagent and workflow `predefined_agents` lists, each `{ agent = { id = ..., version = ... } }` entry determines which version of its agent runs, and a literal `version` pins it. A `{ self = {} }` entry lets the agent delegate to copies of itself.

```hcl
multiagent = { multiagent_20261001 = {
  subagents = { enabled = { predefined_agents = [
    { agent = { id = anthropic_beta_agent.transcriber.id, version = 3 } },
    { self = {} }
  ] } }
} }
```

The transcriber entry stays on version 3 when that agent gets new versions.